A student training for a national olympiad solved a tiling problem with three pages of cases. Near the end he noticed a quantity that never changes, and now he suspects most of those pages are unnecessary.

His suspicion matches the first question of the Presentation Pass Prompt in Anthropic's math-olympiad plugin, a prompt in `presentation_prompts.md` for rewriting a proof already verified as correct. The question is called "Hindsight shortcuts," and it asks: "Now that you know the answer, is there a 3-line argument?" The reasoning is that the discoverer built machinery in order to find the key step, while the person presenting already has that step. The prompt therefore asks whether the machinery can be discarded. Its classic case is a long case-bash that collapses in hindsight once the invariant is spotted. The student should try starting from the invariant and see whether the cases are still needed.